**Why is "Validate tool calls" showing as off and locked on my Inference hooks page? I thought it was enabled by default.**

It is on by default, but it depends on another switch. **Check prompts and tool calls**, also on by default, sends each prompt to your AI security server. While that switch is off, **Validate tool calls** shows as off and you can't change it. Turn the prompt switch back on to regain control.

When active, **Validate tool calls** also sends the tool calls in each of Claude's responses to the server and waits for its verdict before they run. It has no effect while **Enforce verdicts**, the main Inference hooks control for a Claude Enterprise organization, is off.